A success message for an MCP server change that never landed on disk was possible in Claude Code versions earlier than v2.1.283. The command claimed the add or removal had worked even though `~/.claude.json` didn't receive the change. Releases from v2.1.283 on report that failure as an error. The three commands that behaved this way were `claude mcp add`, `claude mcp add-json`, and `claude mcp remove`.